**Writing, linting and documenting APIs from Claude**

Someone who writes an API description, lints it and produces documentation for it with Redocly can add a plugin to Claude for that work. It brings skills in three areas, namely Redocly docs projects, lint rules and Redocly CLI. It also lets Claude search Redocly's documentation live by way of the Redocly MCP server. The Claude marketplace on claude.com lists this plugin under the name Redocly.